**Continuing a Claude Opus 5.6 conversation from a different organization**

*We have two organizations on the Claude API and spread traffic across them. On Opus 5.5 any turn could go to either one. Still fine on 5.6?*

That depends on whether the two are linked. Thinking blocks (the model's reasoning, sent back as part of the history) aren't tied to an account on Claude Opus 5.5. Claude Opus 5.6's blocks work only in the account that produced them or in a linked one, and the API drops them elsewhere. On the Claude API, an account means an organization.

A turn routed to an unlinked organization therefore loses those blocks, even when no error comes back. If you use several accounts, continue each conversation where it started, for example by recording the originating organization and routing later turns there.